**Can you walk me through costing a Claude API latency search from start to finish? I've never priced one.**

Fetch the current Models Overview and Pricing documentation first, then price in two phases.

Before anything has run, build a range from the token counts in your logs or code, and label it an estimate.

Once the baseline run (your current setup on the eval) is done, price the baseline from its measured cost per request. For every other configuration, meaning a combination of model, effort and thinking, send about twenty requests spread over the task types. Those requests check that the API accepts the configuration, and you read them only for acceptance, tokens and seconds. They are not a quality result.